An advisor's confirmation of the holdings and of the write action comes before any portfolio is built, imported, modified or cloned through the BlackRock Advisor Center plugin's portfolio-building skill. A user might ask Claude to assemble a portfolio from tickers or weights, or to create one from a statement, and those requests are handled on that condition. The skill responsible is named `guided-portfolio-builder`.